Silent failure is the risk when a second version of a Claude app joins a `/claude-api build-eval` eval. The report builds normally even when the files that describe the edit were forgotten, and the result is a blank Harness Changes panel. Those non-baseline files are `change.md`, `change.patch` and the `<name>.before.<ext>` plus `<name>.<ext>` pairs. A baseline-only eval has no use for them, but they start to count once a manual step or `/claude-api hillclimb` adds `v1/`.